**Q: Our Claude Code self-hosted sessions do get a runner eventually, but some teammates say they wait ages. Is there an alert for slow waits rather than a stuck queue?**

There is: `ClaudeOrchestratorQueueWaitHigh`. It fires with severity `warning` when over 1% of queue waits in the last 10 minutes exceeded 160 seconds, and that condition holds for 5 minutes.

```yaml
- alert: ClaudeOrchestratorQueueWaitHigh
  expr: |
    histogram_quantile(0.99, sum by (namespace, le) (
      rate(claude_code_self_hosted_orchestrator_session_queue_wait_seconds_bucket[10m])
    )) > 160
  for: 5m
  labels: {severity: warning}
```

The Prometheus rule is for on-demand runners only, where the autoscaling orchestrator starts runners as sessions queue, and you can load it without editing a namespace. Self-hosted environments are in public beta on Team and Enterprise plans.